Reading through a tool's activity log, security analyst Nkechi has a practical question. When a colleague asks Claude in a Slack channel to open a file using that colleague's own access, whose name will the entry show?

For Claude Tag (beta), Anthropic's product for adding Claude to a Slack channel, the answer depends on which connector did the work. Everything Claude does through a user's personal connector, a tool connected to that user's own Claude account, appears in that tool's own log under the user's account, the same way direct-message work does. The channel's own work stays under the channel's service account, which Anthropic describes as the one a security team already follows. Nkechi would find the colleague's request under the colleague's account and channel work under the service account. Anthropic described this on September 24, 2026.